`obj[:prop]` and `obj => {prop: prop}` differ in reach within the Anthropic Ruby SDK. The bracket form reads any field of a parameter or response object, including fields unknown to the SDK. The pattern-matching form destructures known fields. Objects get both abilities from their common base class, `Anthropic::Internal::Type::BaseModel`.

```ruby
anthropic = Anthropic::Client.new
message = anthropic.messages.create(
  max_tokens: 1024,
  messages: [{role: "user", content: "Hello, Claude"}],
  model: :"claude-opus-5-6"
)

message => {content: content}           # known field
puts(message[:my_undocumented_property]) # unknown field
```